# Troubleshooting guide: the road trip planner quickstart

This guide covers the road trip planner, a Next.js chat on a Claude Managed Agent session in the anthropics/claude-quickstarts repository.

**Before diagnosing anything.** The project's CLAUDE.md has Claude begin any debugging request by invoking `/claude-api`, which loads the Managed Agents API reference so that SDK field names are looked up and not guessed. Next comes `skill.md`, read in order with the user. It contains the debugging table along with the key signups and the provisioning step.

**If `ant apply` prints `refusing to apply`.** Re-runs normally publish file edits onto the resources that already exist. A refusal signals that one of them was changed or archived in the Console. CLAUDE.md directs Claude to put the reason in front of the user before reaching for `--force`.

**If calls to a vendor API fail.** Check two lists, both named `allowed_hosts`. One is on the environment and one is on each vault credential. The vendor host must appear in both as an exact host, without wildcards. Dropping either one breaks the calls, and the two failures look different.

**If the reviewer agent's critique stops appearing.** Look at the "Review step" part of the planner prompt. It alone decides when the planner messages the reviewer, because neither the user nor the app requests a review. Weakening it removes the review with no warning.

**If the chat does not resume after a reconnect.** Confirm that every EventSource connect and reconnect still fetches the event log from `/api/session`. The event stream is a tail that replays nothing, and previews are never persisted, so this fetch is the app's whole resume mechanism.